**Where a change to a repository's Claude Security scan settings is recorded**

When someone switches the branch or edits the directories for a repository inside a Claude Security scan project, the change appears in the activity feed of the Claude Compliance API (`GET /v1/compliance/activities`). Every such entry has an `actor`, an `asset_id`, a `workspace_id` and the `scan_project_id` of the project holding the repository, for example "spj_...". The entry's type is `claude_security_scan_project_asset_updated`, and the object is named `ClaudeSecurityScanProjectAssetUpdated`.